**One number for the whole prompt**

Scores of 10, 4 and 9 each describe a single answer from Claude, but a developer needs a figure for the prompt itself. Averaging provides it: those three scores give 7.66, an objective measurement of how the prompt performed across its sample questions. The averaging happens once a grader has finished scoring every response, and it completes step 4, "feed through a grader", in a typical prompt evaluation workflow.